**Q: I'm new to this. I created a tunnel with the Claude API, got a 200 and a hostname back, and now it's refusing my MCP traffic. Did creation fail?**

Creation worked, and the refusal is expected at this stage. A tunnel freshly made with `POST /v1/tunnels` rejects MCP (Model Context Protocol) traffic until at least one CA (certificate authority) certificate has been added to it. Add a CA certificate to the tunnel you already have.

Avoid calling Create Tunnel again as a fix. The call is not idempotent, so you would get a second tunnel with a new hostname, and it would reject traffic for the same reason. The Tunnels API is in research preview and requires the `anthropic-beta: mcp-tunnels-2026-06-22` header.